Before handing a GitHub repository task to Claude Code running remotely, Oluwaseun wants to know where the commands execute and whether his GitHub token ends up sitting next to them.

A Claude Code cloud session answers both questions. By default, it runs its shell commands and file edits in an isolated, Anthropic-managed virtual machine. Two proxies surround that VM. A network proxy enforces a default allowlist. A separate proxy holds the GitHub token outside the sandbox and issues scoped credentials for repository access inside it, so Oluwaseun's token stays out of the VM. These defaults apply to Anthropic-managed sessions; sessions that an organization routes to a self-hosted environment run on that organization's infrastructure instead. Cloud sessions require a Claude subscription, and a session that can reach the network can still leak data Claude can read.